**Decision Guide: What to Ask of the Orion Plugin for Claude**

Orion's plugin for Claude draws on Orion Connect, the company's portfolio accounting solution, and Redtail, its CRM. Orion presents four main uses for it: meeting preparation, follow-up capture, pipeline prioritization and turning reports into talking points. The right request depends on the task at hand.

**If a client meeting or interaction is coming up,** ask for a client update. You get a meeting agenda with proposed talking points, assembled from the client's performance, holdings, recent activity and relationship history. Orion says the agenda rests on the same data that the firm already trusts.

**If a meeting has just ended,** use the follow-up capture, which starts from your meeting notes.

**If you are deciding whom to contact next,** ask about the opportunity pipeline. The plugin gives a read on where opportunities stand, which ones are stalled and which are close. It also supplies a prioritized list of prospects and clients worth reaching out to next.

**If you have a report to discuss,** point Claude at it. The notable activity is called out, and talking points are ready for your next conversation with a client or with your team.

Meeting preparation and report review both produce talking points, but they begin differently. The first begins with a request for an update on a client, and the second begins with a particular report.